An `agent.custom_tool_use` event in Claude Managed Agents gives a hand-written loop four things to read: `id`, `name`, `input` and `evaluated_permission`. The `name` and `input` say which of your tools to run and with what arguments, and `id` is what your reply refers to. `evaluated_permission` is allow, ask or deny, and it decides whether the tool runs. A TypeScript SDK loop over the beta session stream branches on it:

```typescript
case "agent.custom_tool_use":
  switch (event.evaluated_permission) {
    case "allow":
      // run the tool, send the result
      break;
    case "ask":
      // get a decision first
      break;
  }
  // deny: do nothing
  break;
```